**Quick one: I have a plugin ID from a log line. Do I need write access to see what it is in our Claude Enterprise org?**

No, read access is enough. The Plugins API, available to Claude Enterprise organizations only, has a lookup endpoint, `GET /v1/organizations/plugins/{plugin_id}`, that returns the single plugin with that ID. It needs an Enterprise Admin API key carrying the `read:plugins` scope. You don't have to page through the full plugin list to find it. With the Python SDK, the method is `retrieve`:

```python
import anthropic

client = anthropic.Anthropic()

plugin = client.organization.plugins.retrieve("plugin_01Hq3vX8kZcN2mB7pR4tY9wL")

print(f"id: {plugin.id}")
print(f"name: {plugin.name}")
```

Claude Platform (Claude Console) organizations and organizations with HIPAA readiness enabled cannot use this API.